A sales engineer has used Claude for months to search his company Outlook. A colleague mentions that Claude sends her follow-up emails, yet his Claude only reads.

What he is missing are write tools, the part of Claude's Microsoft 365 connector that takes actions such as sending email, managing calendar events, creating files and sending Teams messages. On a work or school account they need two admin steps. First, a Microsoft Entra administrator must consent to updated permissions. Second, the organization must enable write tools for his account.

Anyone who connected before write tools launched, or before the Teams write tools launched, should ask their admin to complete both steps. Until write tools are enabled, the integration is read-only. One date also matters: on or after December 9, 2026, write tools still blocked by default will be turned on and set to Needs approval, unless an admin set them, or the whole connector, to Blocked.